Dilution under the TDRA calls for a fame analysis, which a first-pass trademark triage does not try to perform. Trademark dilution therefore receives no more than a preliminary flag, and the same limit covers trade dress and famous-mark claims. The skill that draws this boundary is `/ip-legal:clearance`, which belongs to the ip-legal plugin in Anthropic's claude-for-legal repository and produces a flag list for attorney review.